**Calls to my tool arrive incomplete. Where do I start debugging?**

*I'm building on the Claude API with `claude-opus-5-6`. My `get_weather` definition has a two-word description, and some calls show up without `location`. A teammate says to add more parsing code.*

Start with that description. An invalid tool call, such as one missing a required parameter, usually means Claude wasn't given enough information to use the tool correctly. While you're developing, the best approach is to write more-detailed `description` values in your tool definitions and then try the request again.

Two other options exist. You can continue the conversation with a `tool_result` marked `"is_error": true` that names the missing parameter, or use strict tool use, `strict: true` on the definition, so inputs follow your schema.